A flower-delivery shop's ordering bot on `claude-haiku-5-5` has to stop offering same-day slots after the noon cutoff and also be told why. The developer expects to need two separate messages.

One is enough. With mid-conversation tool changes in the Messages API (beta; header `inline-tools-2026-09-15` or `mid-conversation-tool-changes-2026-07-01`, by platform), `tool_addition` and `tool_removal` blocks go in the `content` array of a `role: "system"` message, alone or beside `text` blocks:

```json
{
  "role": "system",
  "content": [
    {"type": "text", "text": "The same-day cutoff has passed."},
    {
      "type": "tool_removal",
      "tool": {"type": "tool_reference", "name": "book_same_day"}
    }
  ]
}
```

Here `book_same_day` remains declared in `tools`. The withdrawal applies from that point in the conversation onward. Two limits govern position: the message must meet the usual placement rules for mid-conversation system messages, and it can't directly follow a paused turn.